**`version` and `rules` in a Claude Approvals policy file**

`version` and `rules` are the two required top-level keys of `.claude/approvals.yml`, the policy file that tells Claude Approvals who has to approve a pull request and when Claude may approve it. `version` gives the schema version and is written as the bare number `1`. `rules` holds a list of rules, and their order doesn't matter. Four more top-level keys are optional: `mode`, `nested`, `run`, and `locals`, the last being a map of names to values that the file reuses.

```yaml
version: 1
rules:
  - purpose: "Every change takes one person."
    paths: ["**"]
    verdict: { claude: comments, seats: 1 }
```